At a small brewery, a chat helper on claude-sonnet-5-6 scales beer batches by calling a function that does arithmetic on volumes and grain weights. The developer has been adding reminders to the prompt ("send numbers as numbers") and would prefer something enforced over something requested.

Strict tool use on Claude Platform exists for this purpose. It enforces JSON Schema compliance on the inputs that Claude passes to a tool. The tool's parameters are validated, so the scaling function gets correctly typed arguments.

The developer describes the parameters and their types in the tool's `input_schema`, then sets `"strict": true` at the top level of the tool definition. Type-safe parameters are guaranteed when the response's stop reason is `tool_use`, so the brewery's code runs the function only in that case.